The tabular-review skill in Anthropic's corporate-legal plugin says of its formula injection defense, "This is not optional." The defense prefixes document-sourced cell text with a single quote so that it is not executed as a formula. The skill's reasoning is that a spreadsheet which triggers a macro or exfiltrates data via DDE (Dynamic Data Exchange) when the user opens it in Excel is a supply-chain attack on that user. CSV output must additionally escape embedded commas, double quotes and newlines with RFC 4180 quoting.